`chat_event:write:admin` is one of Zoom's classic OAuth scopes, the named permissions that tie a Zoom app to a set of associated APIs. Its description reads "Manage account's chat event info", and it has exactly one associated API: Star or unstar a channel or contact user. The scope appears in the Chat group of `classic-scopes.md`, the reference file in the oauth skill of the Zoom plugin for Claude, published in the anthropics/knowledge-work-plugins repository.